Output token usage and the stop reason of a streamed Claude Messages API tool call arrive together, but at different depths of the JSON. A parser reads the reason from `delta.stop_reason` and the count from `usage.output_tokens`, because `usage` is a sibling of `delta` and not a child of it. In an example weather request to `claude-opus-5`, those values are `tool_use` and 89. The event that carries both, shortly before the stream ends with `message_stop`, is `message_delta`:

```sse
event: message_delta
data: {"type":"message_delta","delta":{"stop_reason":"tool_use","stop_sequence":null},"usage":{"output_tokens":89}}
```